After a round of outreach, the owner of a packaging supply business opens her inbox to a stack of responses. She wants them grouped by what each sender means, and she would like help writing back without giving up the final say on what is sent.

The Meerko plugin for Claude, listed on the Claude marketplace, includes triage-replies for this job. Meerko's listing says that triage-replies sorts new replies by intent and drafts answers for the user to approve. So the owner gets two things: her new replies sorted, and draft responses that she approves. This matches the plugin's general default, under which every email waits for the user's approval. The triage-replies component uses the Meerko MCP server, and it is one of five in the plugin, alongside find-leads, first-customers, pipeline and write-sequence.